A product manager wants a figure for the launch post of a Claude-powered wedding-toast writer. The developer has one: the eval score rose over several rounds of tuning. The eval was too small to divide, though, so no cases were kept out of reach of the analyzer, the part of the loop that reads transcripts and proposes changes.

When eval hill-climbing runs without a held-out set, the report should label each round's score as **directional**. An improvement that holds across reps, meaning repeated runs of the same prompts, is real signal, and the developer can use it to decide what to try next. The headline is nevertheless a number to iterate on and not one to publish, so it stays out of the launch post.